**Worked example: tracing a failed sign-in in Claude Enterprise audit logs**

An employee tells an Owner of a Claude Enterprise organization that a magic link didn't let her in yesterday morning. The Owner exports the audit logs and works through the columns.

1. **Narrow by time.** `created_at` holds the datetime when each log was written, so the Owner keeps only yesterday morning's rows.
2. **Filter the `event` column.** Two event types concern magic links: `user_requested_magic_link` and `user_attempted_magic_link_verification`. The `event_info` dict of each contains `email_address` and `is_successful`. Here the request shows success and the verification attempt doesn't, which locates the failure at the second step.
3. **Look for phone verification.** `user_sent_phone_code` and `user_verified_phone_code` would list a `phone_number` and a `channel`, either SMS or Call. None appear for her.
4. **See how she eventually got in.** The candidates are `user_signed_in_sso`, whose event info gives the SSO `domain`, and `user_signed_in_google` or `user_signed_in_apple`, which give the `email_address` used. A Google sign-in with her address follows, and later a `user_signed_out`.
5. **Compare the clients.** `user_agent` carries the User Agent header detailing the program that executed the event, and `client_platform` indicates iOS or Android for mobile platforms. Along with `ip_address` and `device_id`, these are strings that are filled only if available and can otherwise be None.

Two more columns were on hand: `actor_info`, a dict about the actor if available, and `entity_info`, a dict about the affected entity if relevant. Had the account's name looked different from expected, a `user_name_changed` event would show `old_name` and `new_name`.